Each morning a veterinary clinic's scheduling assistant begins with no idea which vets prefer short appointments or which rooms were rearranged last week. The developer's fix so far is a text file of lessons learned, pasted into the first message of every new session by hand.

Claude Managed Agents has a resource for this need: the memory store, which provides persistent memory across sessions. Resources are the things attached to a session, alongside files and GitHub repositories, and a memory store is attached as a resource with `type: "memory_store"`.

The limit to plan around is 8 memory stores per session. A clinic that wants one store per vet for a staff of twelve cannot attach them all to a single session. One warning applies if tool execution runs in a `self_hosted` environment, on the clinic's own infrastructure: memory stores behave differently there than in a cloud environment.